`replaceHeaders` is the builder method a Claude Java SDK interceptor must call to set its own `anthropic-version` in the release for API version `2026-10-21`. The default header is already on the request when the interceptor runs, so `putHeader` would add a second value beside it.

```java
// Before
request.toBuilder()
    .putHeader("anthropic-version", version)
    .build();

// After
request.toBuilder()
    .replaceHeaders("anthropic-version", version)
    .build();
```